# Worked example: planning a Claude Managed Agents upgrade in TypeScript

A team runs Claude Managed Agents through version 0.94.0 of the Anthropic TypeScript SDK. Its roadmap lists six features, and it wants the lowest version that supports them all.

1. **Multiagents and webhooks.** Version 0.95.0 (2026-05-06) added both, along with outcomes and vault validation. The minimum so far is 0.95.0.
2. **Self-hosted sandboxes.** These arrived with sandbox helpers in 0.97.0 (2026-05-19), which becomes the new minimum.
3. **Deployments.** Version 0.104.0 (2026-06-09) added deployments and environment variable credentials.
4. **Webhook events about deployments.** Agent and deployment webhook events were a later addition, in 0.109.0 (2026-06-30). That release also delivered event delta streaming, agent overrides, reverse pagination and vault credential injection scoping.
5. **Model effort.** Version 0.113.0 (2026-07-22) added it, together with initial session events and threads delta streaming.
6. **Session budgets.** Support shipped in 0.116.0 (2026-08-07), next to the advisor tool, pinned inference location and skills auto-loading from GitHub. A Managed Agents budget's amount is in cents, so "500" is $5.

The highest number on the list is 0.116.0, and that is the answer for the roadmap as written. The upgrade also brings bash tool timeout and abort errors that can be matched by class, another change in 0.116.0.

Suppose the team then asks for memory with its self-hosted sandboxes. The answer moves to 0.120.0 (2026-08-19), the release that added self-hosted sandbox memory and Managed Agents web search config.